A document that you know exists but Claude can't find calls for two checks. Can you open it yourself, directly in Microsoft 365? Is it saved in SharePoint or OneDrive, or does the only copy sit on your computer? Both questions matter because the Microsoft 365 connector for Claude acts with your account's existing access and searches documents in OneDrive and, for work or school accounts, SharePoint.